A QA engineer named Devon leaves a long test-repair job running on his office desktop and wants to follow it from a browser in a meeting room. Remote Control in Claude Code does that, because it opens a window from claude.ai/code onto a session that runs locally. Devon's attempt ends with "Couldn't verify your organization's Remote Control policy", and he starts drafting a ticket asking who banned the feature.

The ticket is premature. This message means Claude Code hit an error while reading the organization's policy. It is related to "Couldn't verify Remote Control eligibility", which appears when the feature-flag service can't be reached, and both have the same fix. Devon retries once his desktop has network access. To get details on what went wrong, he runs the diagnostic command:

```bash
claude doctor
```